Deny rules in Claude Code's settings are visible to Claude when a session runs in auto mode, the permission mode that routes tool calls through a classifier instead of showing routine prompts. Claude can read these rules so that it can avoid actions that would be blocked. Claude can also quote a rule in its replies, so the wording of a deny rule should never contain a secret.